Two requests land on an IT lead's desk in the same week: the quality team wants its records connected, and engineering wants the product data system connected. She needs to know which job is likely to grow. The Claude for Manufacturing plugin's known-systems reference separates the two categories.

Quality or QMS (quality management system) products, listed as ETQ, MasterControl, Greenlight Guru and IQS, are mostly REST, and the registry of access tiers puts ETQ and MasterControl at Tier 3. Access to PLM (product lifecycle management) systems, listed as Windchill, Teamcenter, Arena and Autodesk Vault, varies widely, and Vault is on-prem. Windchill and Teamcenter are rated Tier 3 or 4 and described as heavy enterprise PLM, with the warning: "Scope tightly or it becomes its own engagement". If engineering runs either one, she should define that request narrowly.